Drafting notes for a tee-time management tool, a developer at a golf-course operator writes Claude's address for the login server with `:8443` on the end and adds a task to create a second connector for it. Both entries are wrong.

In a Claude Enterprise MCP tunnel, a route to the OAuth authorization server looks like this:

```yaml
routes:
  auth: https://sso.example.corp:8443
```

Claude reaches it at a tunnel hostname made of the route's name plus the tunnel domain shown on the tunnel's page in claude.ai, for example `https://auth.abc123.tunnel.anthropic.com`. That URL carries no port, and the route needs no connector.

The target address deserves a check too. Every path on that internal host and port becomes exposed to Claude and to any process able to reach the proxy, so if possible, point the route at an address that serves only the OAuth endpoints.